A sports-statistics company hosts everything on Amazon's cloud and wants a Claude agent that farms out match analysis to helpers and consults a stronger model on disputed calls. The architect must choose where to run it.

This is multiagent orchestration in Claude Managed Agents. It is in beta on every model and needs the beta header `managed-agents-2026-04-01`. Four platforms offer it: the Claude API, Claude Platform on AWS, Claude Models on Google Cloud (Anthropic managed), and Amazon Bedrock.

Bedrock carries a restriction that matters here. Its `multiagent` block takes only the `coordinator` type; the `multiagent_20261001` type and advisor models are not available. Delegating to listed subagents fits `coordinator`, but the consulting model the architect wants is an advisor. That requirement points to one of the other three platforms, such as Claude Platform on AWS.